**Choosing among several earlier file states**

When Claude changes files across several prompts in a Claude Agent SDK session, the state you want back may lie somewhere in the middle. Keep a list with one record per checkpoint (each prompt that starts a turn), holding the user message's UUID as the id plus details such as a description and a timestamp. After the session ends, pick any record and rewind to its id. The name of this pattern is "multiple restore points." A Python record:

```python
from dataclasses import dataclass
from datetime import datetime

@dataclass
class Checkpoint:
    id: str
    description: str
    timestamp: datetime
```